A network log shows calls going to `claude.googleapis.com`. The repository imports a client whose name includes `GoogleCloud`, or the `googlecloud` package if the language is Go. The project's IAM policy grants `roles/claude.user` to developers, `roles/claude.viewer` to some accounts and `roles/claude.admin` to others. Each of these findings points away from Google Vertex AI and toward the offering that Anthropic operates, Claude Models on Google Cloud (Anthropic managed).